**Can I work out how far along a workflow run is by looking at which stage each thread belongs to?**

No, because nothing exposes that link. In Claude Managed Agents (beta), no event or field says which phase (a declared stage of the workflow) a run's thread works in. Track progress with the phase events, `workflow_run.phase_started` and `workflow_run.phase_ended`:

```json
{
  "type": "workflow_run.phase_started",
  "id": "sevt_01def...",
  "workflow_run_id": "wrun_01J8XkN5uT3vHpLqRfWdY2",
  "workflow_run_phase_id": "wrph_01Kd3a1f3",
  "processed_at": "2026-10-09T14:01:46Z"
}
```

The `workflow_run_phase_id` value identifies the phase. It is an `id` from the `phases` array of the run's `workflow_run.created` event, but the API doesn't guarantee that match, so handle an ID you can't find there.